**Q: Our job pipeline for Claude Managed Agents logs two stages, "session created" and "agent working". At which stage would a mistyped repository or file mount fail, and does "created" mean a sandbox is running?**

A bad mount fails at the first stage. When you call `sessions.create()`, Claude Managed Agents resolves the resources attached to the session, so a broken mount comes back as an error from that call, before the run has spent any tokens. Put your error handling for mounts around session creation.

As for the sandbox, the container where the agent's tools execute, the answer is no. Creating a session does not by itself provision it. Read a successful "session created" entry as "resources resolved", and avoid labeling it "sandbox running".